`source` and `content` are the two ways to supply a command's body in the `commands` object map of a Claude Code `plugin.json`. `source` is the path to a Markdown file, relative to the plugin root. `content` is the Markdown itself, written inline. Every entry needs exactly one of the two, and validation fails for an entry that has both or has neither.

```json
{
  "commands": {
    "status": { "source": "./commands/status.md", "argumentHint": "[env]" },
    "about": { "content": "Explain what this plugin provides." }
  }
}
```